**How to restrict Claude Code in the desktop app**

An administrator who rolls out Claude Code through the desktop app configures most desktop limits in managed settings, meaning the settings that the organization deploys. Four decisions cover sessions, browsing, MCP servers and transcripts.

1. **Decide where sessions may run.** Add `disableDesktopLocalSessions` to turn off Desktop Code sessions that run on the device itself. SSH sessions to other hosts and cloud sessions stay available, so this key alone does not end desktop use. It is accepted only in managed settings.

2. **Pick a Browser pane limit.** Use `browserExternalPageTools` if the goal is to keep Claude's tools away from external pages. Use `disableBrowserExternalNavigation` if the pane should be limited to localhost for people as well as for Claude. Both keys are managed-only.

3. **Set the reach of the MCP lists.** The managed-only key `desktopMcpServersListScope` chooses where the managed MCP lists apply to servers that were added in the desktop app.

4. **Set a transcript age limit.** `desktopSessionCleanupPeriodDays` puts a limit in days on transcripts from Claude Desktop's Code tab. Unlike the keys above, it may also go in user settings (`~/.claude/settings.json`), though not in a project or local file. A separate key, `cleanupPeriodDays`, chooses how many days Claude Code keeps transcripts before deleting them, and it is valid in any settings file: user, project, local or managed.